A teardown of the Claude Gateway Cloud Run Terraform example (anthropics/claude-code) halts at the VPC network step, and this is intentional. To finish, wait until the Cloud SQL instance is gone, run `gcloud services vpc-peerings delete --service=servicenetworking.googleapis.com --network=cc-gateway-vpc --project=<project>`, and then repeat `terraform destroy`. The halt occurs because the Private Services Access peering, which all private-IP services on the VPC share, is left in place by its `deletion_policy = ABANDON` setting.